Writing a runbook for a food-bank scheduling app, Eli needs the identifier of every Claude project area, including the original one that came with the organization. The list he pulled from the API has all of them except that one.

The areas are workspaces, their IDs begin with `wrkspc_`, and the original is the default workspace. Claude Platform offers two places to look up an ID, and they treat the default workspace differently.

The Workspaces page in the Claude Console, at `platform.claude.com/settings/workspaces`, has an **ID** column. The page lists the default workspace along with the rest, so Eli can read its ID there directly.

List Workspaces in the Admin API returns the default workspace only when the request passes `include_default=true`. Adding that parameter fills the gap in his list. The call needs Admin API credentials, such as a Console Admin API key; a key scoped to a single workspace doesn't work.